**Q: I'm writing a nightly cleanup script for Claude Managed Agents. My plan is to archive any agent that looks stale and unarchive it if someone complains. Reasonable?**

That plan depends on an operation that doesn't exist. Archiving an agent with `POST /v1/agents/{id}/archive` is permanent, and Managed Agents offers no unarchive call. Agents have no delete either, which makes archived the terminal state of an agent's lifecycle.

If your script misjudges a production agent as stale, that agent becomes read-only for good. Its existing sessions continue, but new sessions can never reference its ID again. Keep archiving out of routine cleanup for production agents, and use it only when you've decided that an agent should never start another session.